Keeping thinking blocks, as Claude Opus 5.6 and Claude Sonnet 5 do by default for all earlier turns, has one benefit and one cost on the Claude API. The benefit is that prompt cache hits become possible across a conversation. The cost is space: retained reasoning takes up more of the context window. Model performance is not part of the trade, since leaving the blocks in the context has no negative effect on it.